Matching by drug name is how Claude picks out facility-administered drugs that have a code of their own. It looks through the nursing notes or medication-administration record for drugs given by IV push or infusion during the stay. Only certain injectable drugs qualify: those with a pass-through HCPCS C-code in a hospital outpatient encounter. The guidance appears in `procedure-coding`, a skill in Anthropic's anthropics/healthcare GitHub repository.